The scoring model in the lead-triage skill, part of Anthropic's small-business plugin, has four dimensions. Engagement counts email replies, opens and site visits recorded in HubSpot, from the last 30 days only. Company fit and urgency are the second and third dimensions. The fourth is a recency penalty, which subtracts points if a lead's last activity was less than 24 hours ago, because that lead was already touched today.